Everything at the start, only the additions afterward, and everything again if the server can't carry on: that is the upload pattern for a server-held conversation on the Claude Messages API. The opening request, with all messages plus `system` and `tools`, is called create. Each follow-up holding just the new messages and the prior response `id` is called continue. Resending the whole history in a fresh create request, after the API can no longer extend the conversation, is called replay. Together they make up the beta feature message threads.